A research director doubts one valuation multiple in a generated preview and wants to see where it came from without asking anyone.

The earnings-preview-single skill, from the S&P Global partner plugin in the GitHub repository anthropics/financial-services, requires a mandatory appendix table that documents every claim in the report, numeric and non-numeric. Its columns are Ref #, Fact, Value and Source & Derivation. Every number in the report body must be a clickable `<a href="#ref-N">` hyperlink, and the matching appendix row carries `id="ref-N"` so that the link scrolls to it. The IDs run in sequence: `ref-1`, `ref-2` and so on. If a number appears without such a link, the skill counts the report as incomplete. Value holds the exact figure as displayed, and for non-numeric facts, such as "Management flagged tariff headwinds", it is left blank or reads "N/A".